**What SQL runs on save and on load in the Postgres session store example?**

Each operation is one statement. In the reference `PostgresSessionStore` for the Claude Agent SDK for TypeScript, which keeps session transcripts in the `claude_session_entries` table, `append()` performs a single multi-row `INSERT`, with one row per transcript entry. `load()` reads them back with `SELECT entry ... ORDER BY id`. The `id` column is a `BIGSERIAL`, and it is what keeps entries in order within a `(project_key, session_id, subpath)` key. An index on `(project_key, session_id, subpath, id)` accompanies the table. The adapter is reference code that you copy into your project; it isn't published to npm or maintained for production, so load-test it under your expected throughput.